Testing whether Claude's reply equals an expected answer, or whether it includes a certain key phrase, needs neither a person nor another model call. Ordinary code does the work, chiefly through string matching and regular expressions. In Python, an exact match can be as short as `output == golden_answer`, where `golden_answer` holds the reference answer. "Building evals", published in the Claude Cookbook on March 3, 2024, calls this approach code-based grading.